The reporting job at a regional grocery cooperative lets analysts tick any column to break Claude usage down by. Its developer assumed that an unsupported column would simply come back blank, but two of them stop the job.

Most dimensions in Claude Platform's Usage and Cost Analytics API (beta) do return `null` on every row when they don't apply to an organization. These two return an error instead when their condition isn't met:

- `rbac_group_id` needs teams to be available to the organization.
- `organization_id`, and its `organization_ids` filter (`organization_ids[]` in curl), need a parent organization's key.

To report across child organizations, call the API with a `read:analytics` key created at the parent organization level, along with the `anthropic-beta: analytics-usage-cost-2026-08-24` header. The job should offer each of these columns only where its condition holds, or handle the error.